**An absent `thinking` field: two meanings across Claude models**

`thinking` is the Messages API request field that configures extended thinking, and leaving it out means different things on different models. Claude Opus 5, Claude Opus 5.5, Claude Opus 5.6 and Claude Sonnet 5.6 run adaptive thinking in its absence, exactly as if `{"type": "adaptive"}` had been sent. Claude Opus 4.8 and Claude Opus 4.7 read the omission the other way and do not think.